**Q: I uploaded a zip of my `main` branch for Claude plugin marketplace validation. Why is `ref` null, and can I trust `commit_sha`?**

For an uploaded archive, a Claude Plugins API validation report (Claude Enterprise only) always has a null `ref`. `commit_sha` is taken from the archive's comment, where a Git host's download records the commit. It is not verified, and it is null when no commit is recorded there.

Repository validation differs. There `commit_sha` is the full SHA of the commit that was read. `ref` is the branch read by name: the one you requested, or else the one a synchronization of that repository is set to read. It is null for a request by commit SHA, or when no branch is named or set and the default branch was read.